**`-q` / `--quiet` in the MCP Inspector CLI**

`--quiet` (short form `-q`) reduces an MCP Inspector CLI run to its result: the payload on stdout, or the error envelope on stderr if the run fails. It drops status lines, advisory warnings and a stdio server's own stderr. Output that was explicitly requested stays, including the `--strict` report and the `--oauth-debug` trace, as does any OAuth prompt a human must answer. If a quiet run fails for a reason that isn't obvious, re-run it without `--quiet`. `<server>` below is the server target.

```bash
mcp-inspector --cli <server> --method tools/list --quiet
```